Teams that call Claude through a cloud provider can continue stopped turns with a resumption token on Microsoft Foundry, Claude Platform on AWS, Claude Models on Google Cloud (Google managed or Anthropic managed), and Amazon Bedrock's `bedrock-runtime` and `bedrock-mantle`, as well as on the Claude API itself. Bedrock in AWS GovCloud does not have the capability. Each cloud platform's request size limit includes the token, and each has its own method for passing the `resumption-2026-10-08` beta header. The feature behind this is Resumable Messages, in beta on all of these platforms.